A developer running a podcast transcription and summary service throttles his Claude calls using numbers that a colleague typed into a config file months ago. Nobody knows whether they still match what the account is allowed. He would like to read the current ceilings from code.

Organization rate limits are reported by Claude Platform's Admin API at `GET /v1/organizations/rate_limits`. In the Python SDK (releases from August 26, 2026 on), the call takes `model` and `group_type` arguments, shown here with placeholders:

```python
client.beta.organization.rate_limits.list(model=..., group_type=...)
```

The list is paginated, so his code should iterate through it instead of assuming one response holds everything. On API version `2026-10-21`, responses no longer include the `group_type` field and carry `group.type` instead, though the `group_type` query parameter is unchanged. The `ant` CLI gives the same report with `ant beta:organization:rate-limits list`.